After converting every slow tool in a workflow automation product to reply "started" right away, a developer reaches the connector lookup. This custom tool takes a while to search the installed integrations and returns `tool_reference` blocks. Can it follow the same pattern?

It can't. With async tools on the Claude API, a running result (the first answer, with `"status": "running"`) and a late result (output sent afterward for the same call) follow the `content` rules of any `tool_result` block, with one difference: neither can contain `tool_reference` blocks.

Let the lookup finish, then send those blocks in one final result as the call's first result. Nothing in a tool's definition marks it as async and the choice is made per call, so the product's other slow tools can keep answering with running results.